**Q: Just checking: with FastMCP, the docstring I write on a tool function is what Claude actually reads as the description?**

Correct. FastMCP uses the Python function's docstring as the tool description, and it derives the tool's JSON schema from the function's type hints. In this tool from the `build-mcp-server` skill's FastMCP 3.x scaffold, the type hints, such as `id: str`, supply the schema and the one-line docstring supplies the description:

```python
@mcp.tool(annotations={"readOnlyHint": True})
def get_item(id: str) -> dict:
    """Fetch a single item by its ID."""
    return upstream_api.get(id)
```

The skill, which belongs to the mcp-server-dev plugin in anthropics/claude-plugins-official, advises keeping docstrings terse and action-oriented. Its reason is that they "land in Claude's context window verbatim."